**Q: Our MCP server reports progress on long jobs. Can the agent watch that while an MCP Task runs, and do I need new event handlers for tasks?**

No on both counts. In Claude Managed Agents (beta, header `managed-agents-2026-04-01`), an MCP Task is a long-running MCP call in a session with async tools, and it produces the same events as any other MCP tool call. Its `agent.mcp_tool_result` event arrives when the call ends, so your existing handlers apply.

The agent can't see a running task's progress, even when the MCP server reports it. Also plan for cost: the thread stays `running` for as long as the MCP Task runs, so runtime accrues during the wait.